The `AuthServiceEventListener` template in the partner-built Zoom plugin's Windows Meeting SDK reference (Anthropic's knowledge-work-plugins repository) implements four handlers in addition to `onAuthenticationReturn`. `onLoginReturnWithReason(LOGINSTATUS ret, IAccountInfo* info, LoginFailReason reason)` has only a placeholder comment for handling login status. `onLogout()` prints "Logged out", and `onZoomIdentityExpired()` prints "Zoom identity expired". The fourth, `onZoomAuthIdentityExpired()`, signals that the app needs to re-authenticate.

```cpp
void AuthServiceEventListener::onZoomAuthIdentityExpired() {
    std::cout << "Zoom auth identity expired - need to re-authenticate" << std::endl;
}
```